**Does Anthropic's plugin-dev plugin include any ready-made agent templates I could copy, and what shape do they take?**

Yes. The plugin-dev plugin, in the anthropics/claude-plugins-official repository, has an agent-development skill whose triggering guide (`triggering-examples.md`) contains a template library. Among its entries are a test generation agent, a documentation agent and a validation agent. Every template has two halves. The first is a prose `description:` for the agent file's YAML frontmatter, which opens with "Use this agent when you need to...", lists "Typical triggers" and closes by pointing to the body. The second is a "When to invoke" section of prose bullets in that body. The validation agent's first half looks like this:

```yaml
description: Use this agent when you need to validate code before commit or merge. Typical triggers include the user signaling readiness to commit, and an explicit validation request. See "When to invoke" in the agent body.
```